Two tool names, `get_peer_insights` and `find_vendors`, appear together in the Claude marketplace listing of a plugin that supplies in-house counsel insights. No other tools are listed for it. Both belong to Lloyd, which The L Suite offers on a members-only basis to its own community.